`/code-review`, a skill bundled with Claude Code, can be started by Claude without you typing the command. This happens in two ways. When you ask in plain language for a review of your changes, Claude can run the skill. A session-scoped scheduled task whose prompt is `/code-review` also runs the review. Such a task never launches the cloud review, so schedule the command without the `ultra` argument:

```text
/code-review
```